**Who's allowed to submit a connector to the directory?**

I'm a developer on our company's Claude Team plan, but I'm not an Owner. I read that anyone who pays can submit, so I assumed I could send in our MCP server myself.

**Answer:** The general rule is what you read: anyone on a paid Claude plan can submit an MCP (Model Context Protocol) connector to Claude's directory for review. Team and Enterprise plans are the exception, because on those plans an Owner submits. Since you're on Team without the Owner role, ask an Owner in your organization to make the submission. The connector appears in the directory after Anthropic approves it.